If the status line above the message box vanishes on some Claude Desktop on 3P devices after per-system programs are added, those devices may be running an older version. Such versions throw out the entire `sessionStatusLine` setting, including its main `command`, when it contains the `platformOverrides` attribute. The safe order is to finish updating all devices and introduce `platformOverrides` afterward.